The Celayix plugin in the Claude marketplace connects a user's LLM to the hosted Celayix MCP server. With that connection in place, the user can ask the LLM natural questions about Celayix workforce management data. Two examples that the plugin's listing gives are "show shifts for next week" and "who are our active customers?".